**Troubleshooting: fallback credit not applied, reason `variant_fields_present`**

*Applies to the beta Messages API (`POST /v1/messages`), non-batch requests that carry a `fallback_credit_token`.*

**Symptom.** You retried with a `fallback_credit_token`, expecting the retry to be billed as if the conversation had been on the retry model all along. The response's `usage.fallback_credit.status` instead has `type: "not_applied"` and `reason: "variant_fields_present"`.

**Diagnosis.** Read `remove_to_redeem` in the same status object. It lists the request fields to remove so that a retry can redeem the token. The list is present exactly when the reason is `variant_fields_present`. In that case it is never null and never empty, and for every other reason it is absent. It names fields from your own request only, and only after the sealed variant hash matched.

```python
# Python, on the parsed JSON response
status = response["usage"]["fallback_credit"]["status"]
if status["type"] == "not_applied" and status["reason"] == "variant_fields_present":
    print("Remove before re-sending:", status["remove_to_redeem"])
```

**Fix.** Drop the listed fields and send the request again inside the token's five-minute window. That corrected re-send can still redeem the credit.

**What the fix does not recover.** A best-effort retry that was already served has been billed at normal price, and nothing redeems retroactively.

**A separate check.** `fallback_credit` reports the billing outcome of a token. To learn whether a server-side fallback model served a response, look for a `fallback_message` entry in `usage.iterations`, the per-iteration token breakdown. That entry ends a fallback-served turn and replaces `message` for the completing iteration, while declined hops and the serving hop's earlier tool-loop iterations remain `message` entries.